Community connector is the status that an MCP connector submission receives by default in Anthropic's directory, the catalog of plugins and connectors inside Claude. An MCP connector is one remote MCP server that people connect to in order to reach an app or its data. Each such submission is scanned automatically for policy compliance and then, by default, approved as a Community connector. After approval, the developer publishes it.